**Go: collecting project IDs to filter on**

*I have project names from a colleague but the Usage and Cost Analytics API filter wants `claude_proj_...` strings. Writing this in Go. Where do those live?*

They appear in report rows. Run a report with `group_by[]=claude_project_id`, which returns one row for each project, and read `ClaudeProjectID` from the rows. C# uses that same field name, Java calls it `claudeProjectId`, PHP calls it `claudeProjectID`, and the raw name is `claude_project_id`. Pass the IDs to the Go parameter `ClaudeProjectIDs`, which becomes `claude_project_ids[]=claude_proj_...` in the URL.

One case needs extra care: for an upgraded project, add a filter entry for each of its IDs. Reporting by project is in beta under the header `analytics-usage-cost-2026-08-24`.